Token storage for OAuth-enabled Model Context Protocol (MCP) servers is handled by Claude Code. The authentication reference in the plugin-dev toolkit's mcp-integration skill says the tokens are stored securely and gives four properties: they are not accessible to plugins, they are encrypted at rest, they are refreshed automatically, and they are cleared when the user signs out.